**What's the worst a one-line advisor reminder could do? At most it costs one extra consult, right?**

It can also cost quality. With Claude's beta advisor tool, the executor model asks a stronger advisor model for guidance, and a reminder can trigger that call before the executor has read the problem or gathered context. The premature call can then displace a better-timed one.

Anthropic's tests of a nudge at turn 2 show why this matters. On Claude Haiku 4.5, 98 percent of nudged attempts called the advisor immediately, so the reminder largely set when the consult happened. On workloads whose first advisor call normally came at turn 7 or later, the nudge correlated with a 3 to 4 percentage-point drop in task performance. Check your executor's natural timing before adding it.